Viktor, a freelancer, jumps between client checkouts in one Claude Code session and asks whether the per-folder `AGENTS.md` files follow him. They do. The built-in agents-md mod's hook on `Read` looks up the project root live through `$.session.root()`, so `/cd`, a host's directory change and worktree moves are followed. A moved root starts two things over: the sets of nested files already delivered, and the fallback decision about whether the project has its own `CLAUDE.md`.

Two cases attach nothing. A file outside the root gets no `AGENTS.md`, as the engine attaches no nested `CLAUDE.md` there. A run where the engine attaches nothing to a turn gets none anywhere: `--bare` with its `CLAUDE_CODE_SIMPLE`, or `CLAUDE_CODE_DISABLE_ATTACHMENTS`. The hook reads both variables through `$.env.get` on every Read, as the engine reads them on every turn.